A procurement lead at a large retailer heard from a colleague that some companies can offset the cost of trying AI review on their GitHub pull requests. She wants to know whether that applies to her organization before she approves a pilot.

The offer concerns Claude Ship, the set of pull request agents made up of Code Review, PR Steward, and Claude Approvals (the last two in public beta). Eligible Enterprise organizations can claim promotional Claude Ship credits. Being on Enterprise is not the whole test, since only eligible organizations qualify. Who qualifies, the amount, and the dates are set in the credit terms at https://support.claude.com/en/articles/17603594-free-code-review-promotional-credits-for-claude-enterprise, so she should read those before counting on the credits. The agents are normally billed on token usage through usage credits, separately from the plan's included usage.